**We call Claude through Claude Platform on AWS. Can we hand it a complete tool schema partway through a chat?**

Yes, on a supported model such as Claude Opus 5.5 (Claude Sonnet 5 is excluded). Send the beta header `inline-tools-2026-09-15`, which covers adding and removing tools mid-conversation on Claude Platform on AWS, the Claude API, Claude Models on Google Cloud (Anthropic managed) and Microsoft Foundry. Under that header a `tool_addition` block can hold the full definition rather than a `tool_reference` pointing at a declared name. In Python:

```python
{"role": "system", "content": [
    {"type": "tool_addition", "tool": {"type": "tool_definition", "definition": {
        "name": "get_forecast", "description": "Get 5-day forecast",
        "input_schema": {"type": "object", "properties": {"city": {"type": "string"}}}}}},
]}
```

One exception holds during the beta: the computer use and browser use tools can't be defined this way. Declare those in `tools` and add them by reference.